A 401 that survives both renewal with `ant models list` and a new `ant auth login` suggests a different problem from simple expiry. The Anthropic Ruby SDK (the `anthropic` gem, through at least version 2.22.0) and the `ant` command-line tool might not be looking in the same folder for the sign-in. To find out whether their folders differ, look at `XDG_CONFIG_HOME`.